**Troubleshooting: my Claude Console organization exists, but I can't use the Claude API or Workbench yet**

**Situation.** You created an organization in Claude Console and expected to start with the Claude API right away, or you wanted to try Workbench first. You have not bought anything for the organization so far.

**First thing to check.** Ask whether anyone has added usage credits to the organization's balance. Setting up the organization is one step, and funding its account is a separate one. An organization that has been created but never funded is not ready for the Claude API.

**Why it works this way.** Usage credits are a form of prepaid billing. The purchase comes first and use of the API follows, so a new organization has to buy credits before it starts.

**Two mistaken assumptions**

- *"I finished creating the organization, so setup is complete."* Creation alone does not get you to the API. The account must also be funded with usage credits.
- *"I'll experiment in Workbench while the balance is empty."* Workbench is not a way around funding. It needs usage credits in the organization's balance just as the Claude API does.

**Fix.** Purchase usage credits for the Claude Console organization. That purchase meets the credit requirement for both the Claude API and Workbench.